# Four Ways DoorDash Captures Know-How for Reuse

Several practices that DoorDash co-founder Andy Fang described to Boris Cherny on Office Hours take what one person or team knows and put it in a form others can use. Each entry below reflects Fang's account.

**Architectural principles in markdown.** One DoorDash tech lead jotted down the principles he cared about for a particular codebase, a couple dozen and maybe 50-plus, as markdown files inside the GitHub repository. They could then be referenced while the agent was coding. Fang offered this as a successful example of a broader lesson: investing upfront to make a codebase agent-friendly pays off.

**Standardized skills.** A skill, as Fang used the term, is something a person can call and run in the background. DoorDash's mobile development team assembled skills for easily spinning up the simulator and testing particular workflows, replacing instrumentation that would be manual and annoying for an engineer. Standardizing skills across a team was really helpful, he said.

**Gatekeeper checks.** Domain experts, such as iOS specialists, are still required for architecture, memory management, latency and performance, but Fang said far fewer are needed. As gatekeepers they can build agents to check for those things or write their principles in MD files. More people can then move across the codebase as generalists.

**Written artifacts.** DoorDash cut the timelines of some large product launches by more than half with AI, according to Fang. When the company finds a pocket of success like that, it asks the people involved what they did and has them publish a written explanation that others can read.